A retail chain's offboarding job used to drop departing store managers from Claude Enterprise (claude.ai) without trouble. Since IT began syncing staff accounts from the company's identity provider, each removal comes back with a 400.

The job calls `DELETE /v1/organizations/users/{user_id}` in the Claude Enterprise Admin API, and that endpoint has two limits. First, when the identity provider manages membership through SCIM provisioning, removals return 400. The member can then be removed only in the identity provider, so the retail chain's offboarding step has to move there.

Second, members who hold an administrative role cannot be removed through this endpoint. Those roles are `owner`, `membership_admin`, and `primary_owner`, and they are assigned in claude.ai organization settings. A job in an organization without SCIM should check each member's `role` field before deleting and set those cases aside.